One change to an MCP tunnel on Claude Platform has no way back: archiving it. MCP tunnels, which are in research preview, connect agents to MCP servers that run in a private network. A developer who expects to need a tunnel again next week should not select **Archive** in the Claude Console, since an archived tunnel stays archived for good. If the goal is only to replace a credential, **Rotate token** issues a new tunnel token without retiring the tunnel.